Adding new records to a freelancer's business tool is covered by thirteen creation tools. For clients and sales there are `create_company`, `create_contact` and `create_deal`. Project work has `create_project`, `create_project_budget`, `create_task` and `create_time_entry`. Billing has `create_invoice` and `create_invoice_item`, while written material has `create_comment`, `create_doc`, `create_note` and `create_note_link`. All thirteen appear in the tool list of the Bonsai plugin in the Claude marketplace.